Fatima is debugging a session in which Claude Code ran a test suite and then went in an unexpected direction. Her trace shows the tool call, but the output that came back is missing.

Claude Code keeps tool content out of OpenTelemetry trace spans by default. To include it, she sets:

```bash
export OTEL_LOG_TOOL_CONTENT=1
```

Claude Code then attaches a `tool.output` span event to the `claude_code.tool` span. The event can hold raw file contents, Bash command output, and results from MCP tools, WebFetch and WebSearch. Each attribute is truncated at the content limit, 60 KB by default, so very long test output is cut short.

This variable isn't the only route. Tool content also reaches spans through `new_context`, whose gate differs from span to span. Fatima configures her backend to filter or redact these attributes as needed.